The tool naming rules in the mcp-builder skill's best practices reference, published in Anthropic's anthropics/skills GitHub repository, include two instructions about word choice. "Be action-oriented" means starting with verbs such as get, list, search or create, as in the examples `search_users`, `create_project` and `get_channel_info`. "Be specific" means avoiding generic names that could conflict with the tools of other MCP servers.